**What exactly must be true of an IAM principal's policies for it to be locked to a single Claude Console role on Claude Platform on AWS?**

The Console has two roles, Admin and Developer, and signing in takes the `aws-external-anthropic:AssumeConsole` permission. To hold a principal to one role, that action may be allowed only in a statement with a condition on `aws-external-anthropic:Capability`, whose value is `admin` or `developer`. "Only" is the operative word. If any other statement allows `AssumeConsole`, the principal can select both roles at sign-in. A wildcard counts as such a statement: allowing `aws-external-anthropic:*` includes `AssumeConsole` and opens Admin and Developer alike. Check every allow that applies to the principal, not just the conditioned statement.